Provisioning a cloud environment for Claude Managed Agents from Python means supplying a label and a configuration dictionary. The label might be `name="my-dev-env"`. The dictionary might be `config={"type": "cloud", "networking": {"type": "limited", "allow_package_managers": True, "allow_mcp_servers": True}}`. Back comes an environment object, and printing its `id` shows a string that starts with `env_`. The SDK method that accepts those two arguments is `client.beta.environments.create`.